The Commercial Legal plugin for Claude does more than review contracts. According to its marketplace listing, it has three further jobs. It tracks renewals and cancel-by deadlines before they are missed, it routes escalations to the right approver, and it translates its reviews into summaries that, in the listing's words, "business stakeholders will actually read."